A developer on a Java warehouse-inventory system wants Claude to explain stock discrepancies, with calls going through the company's Google Cloud project. The developer looks in the main Anthropic library for a Google-specific client class and doesn't know what to construct.

For Claude Models on Google Cloud (Anthropic managed), the Anthropic-operated Claude API reached with Google credentials, Java plugs a backend into the client builder. Two dependencies are needed, both at the same latest version:

```
com.anthropic:anthropic-java
com.anthropic:anthropic-java-google-cloud
```

`GoogleCloudBackend` comes from the package `com.anthropic.googlecloud.backends`, and it is passed to the builder of `AnthropicOkHttpClient`:

```java
var client = AnthropicOkHttpClient.builder().backend(GoogleCloudBackend.fromEnv()).build();
```

The settings come from environment variables such as `ANTHROPIC_GOOGLE_CLOUD_PROJECT` and `ANTHROPIC_GOOGLE_CLOUD_WORKSPACE_ID`. This client is in beta. When the inventory team upgrades one artifact, it upgrades the other to the matching version.